**Q: I assumed our Bedrock IAM policies and Bedrock API key would carry over to Claude Platform on AWS. What do I need to redo?**

Both need updating. On Claude Platform on AWS, the SigV4 service name (the name used when signing requests) and the IAM action namespace are `aws-external-anthropic`. Your policies also need two STS actions. This replaces `bedrock-mantle` if you used that Amazon Bedrock integration, or `bedrock` if you used `bedrock-runtime`. Note that the older name for the runtime integration is plain `bedrock`.

For API key authentication, replace the Amazon Bedrock API key with a new Claude Platform on AWS API key. Having the key is only part of the job, because you also need the IAM permissions to use it.